**Credentials for a Zoom Meeting SDK Component View embed: what do I need?**

The Zoom plugin's Web Component View runbook, in Anthropic's `knowledge-work-plugins` repository, lists three groups. First come the Meeting SDK app credentials, which are the Client ID and Secret. Second is a Meeting SDK signature/JWT, which the runbook specifies as backend-generated. Third are the meeting identifiers, `meetingNumber` and password, together with a ZAK when needed. The ZAK is the credential that the runbook ties to host start flows, where the user starts the meeting as host, so it is conditional and not listed for every join. Confirming these credentials is step two of the runbook's preflight.